Each Friday, a lab technician cleans an instrument's readings with a small Python program, draws a chart, and then describes the results to Claude by hand. She would like Claude to run the program itself.

This is a job for a custom skill with a script. A skill is a folder containing a skill.md instruction file, and more advanced skills attach executable code files to skill.md so that Claude can run code. Anthropic's own document skills work this way: they use Python (pandas, numpy, matplotlib), JavaScript/Node.js, packages that help with file editing, and visualization tools.

She attaches her cleaning script to skill.md, exercising caution, since scripts are a security consideration in any skill. Code execution must be enabled. Skills are available on Free, Pro, Max, Ultra, Team and Enterprise plans, and in beta for Claude Code users.